**My MCP client stops polling as soon as it sees `"resultType": "complete"`, but the tool output isn't there. Is the server buggy?**

The server is behaving as the example flow of SEP-2663, the MCP Tasks Extension proposal created 2026-04-27, shows. Only the first response, the `CreateTaskResult` returned for `tools/call`, has `"resultType": "task"`. Every `tasks/get` response has `"resultType": "complete"`, including those sent while the task is unfinished:

```json
{
  "jsonrpc": "2.0",
  "id": 3,
  "result": {
    "resultType": "complete",
    "taskId": "786512e2-9e0d-44bd-8f29-789f320fe840",
    "status": "working",
    "createdAt": "2025-11-25T10:30:00Z",
    "lastUpdatedAt": "2025-11-25T10:50:00Z",
    "ttlMs": 3600000,
    "pollIntervalMs": 5000
  }
}
```

Read the `status` field to learn where the task stands. It can be `"working"` or `"input_required"` alongside that `resultType`, and the tool output arrives with `"completed"`.